# How to add a URL policy to a Python browser toolset driver

This applies to the browser toolset class in the Anthropic Python SDK (beta), used with a supported model such as `claude-opus-5-6`. `MyBrowser` is your subclass of `BetaAbstractBrowserToolset20260801`, and `backend` is the object it uses to operate the browser.

**Write the test.** This example allows `about:blank`, plus two sites and their subdomains over `http` and `https`. It is a starting point and isn't production grade.

```python
import re
from urllib.parse import urlsplit

from anthropic.tools import ToolError
from anthropic.tools.browser import BetaURLContext

ALLOWED_HOSTS = ("example.com", "iana.org")
SCHEME_PREFIX = re.compile(r"[a-z][a-z0-9+.-]*:", re.IGNORECASE)


def is_allowed(url: str) -> bool:
    if url.lower() == "about:blank":
        return True
    with_scheme = url if SCHEME_PREFIX.match(url) else f"https://{url}"
    try:
        parts = urlsplit(with_scheme.replace("\\", "/"))
    except ValueError:
        return False
    host = parts.hostname or ""
    listed = any(host == name or host.endswith(f".{name}") for name in ALLOWED_HOSTS)
    return parts.scheme in ("http", "https") and listed


def url_policy(context: BetaURLContext, url: str) -> None:
    if not is_allowed(url):
        raise ToolError(f"blocked: {url} is not on an allowed host")


browser = MyBrowser(backend, url_policy=url_policy)
```

Backslashes become slashes before parsing because a browser reads `\` as `/` in a web URL.

**Wrap it in a policy and pass it.** The SDK calls `url_policy` ahead of your `navigate` method, handing it a `BetaURLContext` and the URL as Claude wrote it. Returning nothing lets the call through. Raising `ToolError` stops `navigate` from running, and Claude reads the error's message.

**Match the scheme handling in `navigate`.** Claude Opus 5.6, like the other supported models, can send a bare `example.com`. The `https://` that `is_allowed` adds stays inside that function, and `navigate` still receives the original text. Apply the same `SCHEME_PREFIX` test there, so the browser opens the URL that the policy approved.